**Making marketplace restrictions apply across a plugin's life**

An IT administrator at a game studio wants all forty engineers on the same vetted set of Claude Code add-ons, because mismatched ones keep causing support tickets. Her workaround is a wiki page asking people to avoid certain catalogs, and she wonders whether later updates could still pull from them.

Managed settings, the Claude Code configuration that an administrator controls, offer two keys that restrict plugin marketplaces (the catalogs that plugins are installed from): `blockedMarketplaces` and `strictKnownMarketplaces`. Claude Code 2.1.117, released April 22, 2026, began enforcing both keys at four points: plugin install, update, refresh, and autoupdate.

She puts her restrictions in those keys and has engineers confirm their version with `claude --version`. If her `blockedMarketplaces` list uses `hostPattern` or `pathPattern` entries, 2.1.119 (April 23, 2026) matters too, since it made those entries enforce correctly.